**Creating test cases for a prompt**

When you need test cases for a prompt, the Python evaluation pipeline in Claude Academy's "Claude with Amazon Bedrock" course can generate them from three details. Describe the prompt's job in `task_description`, list the inputs it needs in `prompt_inputs_spec`, and give the number of cases you want in `num_cases`. Those arguments go to `generate_dataset`, a method on the course's `PromptEvaluator` class.

```python
evaluator = PromptEvaluator(max_concurrent_tasks=5)

dataset = evaluator.generate_dataset(
    task_description="Write a compact, concise 1 day meal plan for a single athlete",
    prompt_inputs_spec={
        "height": "Athlete's height in cm",
        "weight": "Athlete's weight in kg",
        "goal": "Goal of the athlete",
        "restrictions": "Dietary restrictions of the athlete"
    },
    num_cases=3
)
```